**`label_urgent_customer_support`** is an example template for a one-click chat action in the email-agent demo (`anthropics/claude-agent-sdk-demos`). Named "Label Urgent Customer Support Emails" and stored in the TypeScript file `agent/custom_scripts/actions/label-urgent-customer-support.ts`, it identifies and labels support emails that contain urgent keywords or come from VIP customers. Its single parameter, the number `hoursBack`, is optional and defaults to 24.

```typescript
properties: {
  hoursBack: {
    type: "number",
    description: "How many hours back to check (default: 24)",
    default: 24
  }
},
required: []
```